**Q: Our nonprofit just got Claude provisioned. I figured I'd invite everyone now and check that things work afterward. Is that what Anthropic's setup webinar teaches?**

No, it teaches the opposite sequence. Anthropic's on-demand webinar "Claude IT Setup for Nonprofits" shows administrators how to test and verify their Claude setup before inviting the rest of the team. The tool for this is a checklist that lists every setup step together with its console path, meaning the location of that step in the Claude admin console. Anthropic says viewers leave with this checklist. The session treats being provisioned as the starting point, and its stated aim is to take an organization from "provisioned" to "configured and in use".